**I've been fighting this all afternoon: calls through my Claude Platform MCP tunnel come back as HTTP 500, and the cloudflared container logs `No ingress rules were defined`. What did I miss?**

That pairing of symptoms means cloudflared, which holds the outbound connection to the tunnel edge, has no local target to send traffic to. Two additions to the cloudflared service fix it. Pass it this argument:

```
--url http://localhost:8080
```

And give the service this setting:

```yaml
network_mode: "service:mcp-proxy"
```

Add both of them to the cloudflared service definition, not to the `mcp-proxy` service. This applies to MCP tunnels on Claude Platform, which are currently in research preview.